**Q: I pull tool arguments out with a regex on the raw JSON. It worked on Claude Opus 4.1. Any risk on Claude Opus 5.6?**

There is. Claude Opus 5.6 might escape Unicode characters or forward slashes in tool input differently than Claude Opus 4.5 and 4.1 did. Read each tool call's `input` (`Input` in the C# and Go SDKs) with a standard JSON parser instead of matching on raw text.

A second change applies only to migrations from Claude Opus 4.1. String parameters from Claude Opus 5.6 retain their leading and trailing newlines. Review any tool that does exact string matching, since a value that begins or ends with a newline can now reach it.